A junior front-end developer at a travel agency wrote a page that tries to display Zoom Virtual Agent on the line right after the script tag, and she is unsure whether her calls are in the right sequence. The "Lifecycle Order" step of the Virtual Agent 5-Minute Runbook, part of the Zoom plugin in Anthropic's anthropics/knowledge-work-plugins repository, gives the sequence for the SDK:

1. Load the SDK script.
2. Wait for `zoomCampaignSdk:ready` or `waitForReady()`.
3. Register event handlers.
4. Call `open()` / `show()` only after readiness.

Her page skips the second step: loading the script and being ready are separate stages in this order. She adds the wait, using either of the two readiness signals, registers her event handlers next, and moves the `open()` or `show()` call to the end.